**Zoom Phone recording downloads: anything to handle beyond the token?**

Two things, per the phone reference in the partner-built Zoom plugin for Claude. First, handle redirects on the recording download while preserving the auth headers where they are needed. Second, keep a fallback retry path for temporary regressions in scope or permission. Both points sit in the reference's guidance on recording and download URL auth errors, the cases where `download_url` returns 401/403 or a scope error appears. They come alongside its advice to generate a fresh token from the app that owns the needed scopes and to re-authorize after scopes change.